**Confining the server's identity to its secret prefix**

A self-hosted Claude Managed Agents server should use one identity for its secret manager, limited to the name prefix where it writes vault credential secrets. On Google Cloud Secret Manager, you grant this by running the commands written in the comments of `gcp-secret-manager-role.yaml`. AWS Secrets Manager and HashiCorp Vault use a policy that you fill in and attach to the identity the server runs as: `aws-secrets-manager-policy.json` for AWS and `hashicorp-vault-policy.hcl` for Vault. All three files ship in the archive's `iam/` directory.